# Briefing: how the binder-gauntlet dossier limits its own claims

Anthropic's life-sciences repository includes the binder-gauntlet skill, whose dossier template shapes the report on de novo miniprotein binder designs. The deliverable is a markdown dossier with a per-design CSV, written for a reviewer who did not see the work happen. Control numbers sit next to design numbers, and each section finishes with a statement of what it does NOT establish. Several narrower cautions apply as well.

**Specificity.** Designs are scored against every panel protein, with confidence and whether any pose forms. Low scores are wanted for paralogs and off-targets, while ortholog (other-species) rows count as predicted cross-reactivity, desirable or not by use case. The author must say that co-folding confidence tells on-target from off-target only roughly.

**Developability.** Properties such as exposed liabilities, pI (isoelectric point), net charge, charge and hydrophobic patches, aggregation-prone windows and protease-exposed sites are compared to reference proteins if the author has them. Pass/fail language is barred unless a sourced threshold backs it.

**Interface metrics.** Buried SASA (solvent-accessible surface area), shape complementarity, H-bonds/salt bridges, buried unsatisfied polar atoms and interface hydrophobic fraction are uncalibrated unless Rosetta or FoldX is available. Designs and the positive control appear side by side.

**Not checked, and why.** The final section lists each item from Parts A and B of the skill that was not run, with reasons such as an absent tool, a licence, time or no available sequence. It also lists every lab-only property: expression/SEC (size-exclusion chromatography), affinity/kinetics, specificity panel, Tm (melting temperature), protease/serum stability, structure, immunogenicity assays and PK (pharmacokinetics).